# Decision guide: Claude Code won't turn off or remove a plugin

Match the refusal you see to one of these cases.

**Does it say `is required by your organization`?**

```text
Plugin "<name>@synced" is required by your organization and can't be disabled here. Contact your admin to change it.
```

You tried to disable a plugin synced from claude.ai that your organization marks as required, with `claude plugin disable` or from the **Installed** tab in `/plugin`. Claude Code saves nothing, and the plugin remains enabled. Ask an Owner of your claude.ai organization to change the required status on the plugins page in **Organization settings**, at https://claude.ai/admin-settings/skills?tab=inventory.

**Does it name a different, required plugin?** The plugin you tried to disable is a dependency of that required plugin, and Claude Code refuses in the same way.

**Does it start with `"<plugin>" was not uninstalled:`?** You ran `claude plugin uninstall` or chose **Uninstall** in the **Installed** tab. Look at the text directly after the colon.

- *It names a settings file.* Claude Code removed the plugin's entry from `enabledPlugins` and read that scope's settings files back. It found the plugin still switched on, or it met a file that could switch the plugin on and couldn't be read or checked. The plugin stays installed with its saved options, secrets and data intact, since deleting them while a setting could revive the plugin would lose them. Follow the last sentence of the message, then uninstall again.
- *It begins with `installed_plugins.json`.* This is a separate problem: that file holds content your version of Claude Code can't read.